`"type"` inside the `thread` field tells the Claude Messages API which kind of message thread request (beta) it is receiving. There are two forms:

```json
"thread": {"type": "create"}
"thread": {"type": "continue", "previous_message_id": "<previous id>"}
```

The first form goes on the opening turn, together with the full conversation. The second goes on later turns and names the `id` of the response just before. You can write either one in cURL, the CLI or an ordinary SDK request, alongside the `message-threads-2026-08-12` beta header. The SDK thread helper is optional.